Literal, low-quality output and caps on the number of languages in most apps were the faults that Anatole Rozan found when he looked at existing Shopify translation apps. He summed them up as "massive gaps." Structured store data in metafields and metaobjects was also often left untranslated, and internal links that matter for search engine optimization were ignored or broken, according to Anthropic's case study of the company that Rozan co-founded, the e-commerce translation platform Reversia.